"Outbound web identity federation is disabled for your account" is the error that new users of Claude Platform on AWS meet more often than any other setup error. It comes back on every request, starting with the first API call, for as long as the feature stays off. The fix is a one-time AWS CLI command for each AWS account:

```bash
aws iam enable-outbound-web-identity-federation
```